**Starting fresh in Claude**

Starting fresh means opening a new chat with Claude and writing a clearer prompt, in place of continuing an existing conversation. It applies when a conversation has gone off track. In that situation a new chat is sometimes faster than trying to redirect the old one. It is not always the quicker route, so knowing when to start fresh is a judgment that effective Claude users develop.